**Pinning the scan-plugins action**

The `scan-plugins` GitHub Action in the anthropics/claude-plugins-community repository runs a Claude-based policy and safety scan of changed external marketplace entries. Its README tells consumers to always pin the action to a commit SHA and never to `@main`. The reference in a workflow looks like this, with the placeholder replaced by the chosen commit:

```yaml
      - uses: anthropics/claude-plugins-community/.github/actions/scan-plugins@<PINNED-SHA>
```

For guidance on SHA pinning, the README points to `validate-plugins/RELEASING.md`, which belongs to the companion `validate-plugins` action.